A connection, in the Linked billing feature of Claude Platform OAuth (beta), is the tie between a customer's Claude organization and a developer's OAuth app. It is created when the customer approves the app, and that approval happens once. The connection remains until the customer or the developer ends it. Linked billing is how customers pay for a product's Claude usage through their own organization.